**Readiness checklist before connecting Okta to the Claude API**

Run through these items before scheduling an Okta rollout of Workload Identity Federation (WIF), the feature that exchanges an identity provider's token for a short-lived Claude API access token.

**Access and features**

- [ ] API Access Management is enabled in the Okta organization. Custom authorization servers require it.
- [ ] Someone on the team is permitted to create service accounts, federation issuers and federation rules in the Claude Console.
- [ ] The workload can request a token from Okta's `/v1/token` endpoint and can reach `api.anthropic.com`.

**Authorization server choice**

- [ ] The plan names a custom authorization server. The `default` server is one.
- [ ] Nothing relies on the Okta org authorization server, recognizable by its `/oauth2/v1/token` endpoint with no server ID in the path. External parties cannot validate the tokens that it issues directly, because Okta does not publish signing keys for them.

**Okta tasks assigned**

- [ ] One task creates the service application as an **API Services** integration (OIDC, machine-to-machine) and records its generated Client ID.
- [ ] A second task configures the default or a new custom authorization server with an audience, a scope, an access policy and any custom claims to match on.
- [ ] The team has reviewed Demonstrating Proof of Possession (DPoP). Following Anthropic's example might mean turning that requirement off on the application, while production must still meet the organization's security requirements.

**Anthropic task assigned**

- [ ] The team has picked a registration route. In the Claude Console, the Workload identity page (`platform.claude.com/keys/workload-identity`) offers **Connect workload**, then **Custom OIDC**, and the wizard registers the issuer and creates the service account and federation rule. The Admin API accepts the same values.